**A toolbar pressed against the edge**

Yusuf builds a sheet-music editor that musicians open beside their Claude conversation. He wants a slim toolbar flush against the edge nearest the chat, and he wonders whether that strip is his to use.

His editor is an MCP App, and each rendered instance of its UI in Claude is a view. A view should keep its controls within `safeAreaInsets`. When the view is in the side panel, the panel next to the conversation, Claude reports an inset on the edge next to the conversation. That is the edge Yusuf picked, so he moves the toolbar inward by the reported inset instead of placing buttons at the very edge.

The `displayMode` value can't tell him whether he is in the side panel, because it reads `fullscreen` there and in full screen. He follows the insets that Claude reports.